**Finding the code for self-hosted agent sandboxes**

Arjun is an infrastructure engineer who wants to run the sandboxes for his Claude Managed Agents on his own servers. He has cloned the `anthropics/anthropic-cli` repository, home of the `ant` CLI for the Claude Platform, and is searching the CLI's main Go code for the hosting parts without finding them.

Those parts live in their own folder. The repository's `sandboxes/` directory holds the pieces for running Claude Managed Agents self-hosted sandboxes. It is a separate Go module, distinct from the module that builds the `ant` binary, and it comes with a README of its own. Arjun opens `sandboxes/` and follows that README for the sandbox pieces, treating it as its own Go module when he works with the code.